**What's inside a `ThinkingBlock` from Claude, and which parts do I need to keep? I dumped one in PHP and only understood half of it.**

In the Anthropic PHP SDK, `Anthropic\Messages\ThinkingBlock` has two properties to know about. `$block->thinking` is the reasoning text. `$block->signature` is an opaque string, so there is nothing in it for you to parse.

```php
use Anthropic\Messages\ThinkingBlock;

foreach ($message->content as $block) {
    if ($block instanceof ThinkingBlock) {
        echo $block->thinking;
        $signature = $block->signature;
    }
}
```

The signature matters in multi-turn conversations: when you pass a thinking block back to Claude, the signature has to be preserved verbatim, without trimming or rewriting. If `thinking` is empty on a model such as Claude Opus 5.6, the request didn't opt in with `'display' => 'summarized'`.